The **Risk detection** page in Claude Managed Agents is one of two entry points to a flagged agent's findings. Selecting a risk on that page opens the findings for the agent concerned. The other entry point is the email about the flag, where an administrator clicks **Review flagged agent**. Either route leads to the agent's findings, which are grouped by session.